**The `append-system-prompt` flag in Claude Code**

The `append-system-prompt` flag adds instructions to Claude Code's original system prompt and is purely additive: it does not modify Claude's role. It is passed at invocation time and applies only to that invocation, rather than persisting as a file across sessions. The flag increases input tokens, though prompt caching reduces that cost after the first request in a session. Asking for a more verbose or longer style also raises output tokens. Anthropic described the flag in "Steering Claude Code" on June 18, 2026.